Oleg supports developer tooling at a publishing company. A colleague reports that one of Claude Code's tool connections "isn't up," and Oleg's first instinct is to test the network path to it.

Reading the status first can save that work. Four statuses for MCP (Model Context Protocol) servers in Claude Code report a configuration decision:

- `Pending approval`
- `Rejected`
- `Disabled for this project`
- `Blocked by enterprise managed policy`

`claude mcp get <name>` prints these without connecting to the server, so none of them says whether the server is reachable. The two commands also differ in coverage: `claude mcp list` prints all of them except `Rejected`. To see whether a `.mcp.json` server has been rejected, Oleg asks his colleague to run the per-server command:

```bash
claude mcp get <name>
```